Before picking where to run Claude, a developer may want to confirm that direct model prompting is a stable feature there. It is stable on the Claude API and on Microsoft Foundry. On the Amazon side, the same holds for Amazon Bedrock, Amazon Bedrock (bedrock-runtime) and Claude Platform on AWS. Claude Models on Google Cloud has it as stable in both the Anthropic managed and the Google managed form. The feature that provides this access is the Messages API.